**Reclaiming one session's storage in self-hosted Claude Managed Agents**

To get back the `/workspace` volume of a single session on Kubernetes, wait for its turn to end and archive it. The volume is typically gone in about 5 minutes, the same delay that applies to a session ended by an error. Deleting the session works too, usually inside 20 minutes. If volumes aren't disappearing at all, the server may be unreachable or rejecting an environment key. Either condition halts cleanup by the responsible component, the dispatcher that assigns sandbox pods to sessions.